The `bundle_credential_id` field appears in the Claude Tag API's response to deleting a Bundle credential and gives the ID of the credential that was removed. A Claude Tag Bundle holds credentials for outside services that Claude uses from Slack, and the API is a beta for Claude Enterprise organizations only. Some SDKs spell the field in their own style: Java has `bundleCredentialId`, PHP has `bundleCredentialID`, and both C# and Go have `BundleCredentialID`.